A venue-scouting agent for conference planners calls a listings tool, receives a page with missing capacity figures, and moves straight on to drafting a shortlist. The developer wants it to stop and judge what came back before taking the next step.

Claude's thinking between tool calls is called interleaved thinking, and a prompt can steer it the same way it steers thinking before a response. Thinking is especially helpful for reflection after tool use. With adaptive thinking on (`thinking: {type: "adaptive"}`, supported on Claude 4.6 and later models and Claude Mythos Preview), the developer adds:

```text
After receiving tool results, carefully reflect on their quality and determine optimal
next steps before proceeding. Use your thinking to plan and iterate based on this new
information, and then take the best next action.
```

The prompt asks Claude to assess the listing, revise its plan around the gaps, and then act.